# Worked example: what a prompt cache duration costs

The Claude API prices a prompt cache write by its duration, and the price of a cache read depends on the model. List prices in USD per million tokens:

| | Claude Opus 5.5 | Claude Sonnet 5.5 |
| --- | --- | --- |
| Input | $4 | $2 |
| 5-minute write | $5 | $2.50 |
| 1-hour write | $8 | $4 |
| Cache read | $0.20 | $0.10 |
| Output | $20 | $10 |

Take a 100,000-token prefix on Claude Opus 5.5. Writing it costs $0.50 for 5 minutes or $0.80 for an hour, and reading it costs $0.02. If a 5-minute entry expires during a pause, the next request pays $0.50 to write again instead of $0.02 to read. On Claude Sonnet 5.5 every amount halves: $0.25, $0.40, and $0.01. The 1-hour setting thus charges more per write in order to avoid rewrites.

Real sessions show the shape. Anthropic ran a 20-issue triage job on an earlier model, Claude Sonnet 5, whose cache read is $0.20 per million tokens:

| Turns paused | 5-minute cache | 1-hour cache |
| --- | --- | --- |
| None | $0.60 | $0.70 |
| 5% | $0.69 | $0.70 |
| 10% | $0.99 | $0.71 |

The 1-hour column barely moves, while the 5-minute column climbs. The tie at 5% reflects that draw, whose pauses happened to land on small prefixes, so it is not the crossover point. The break-even, taken as the median across sessions of the share of turns preceded by a cache-outlasting pause, was about 3.3% on Claude Sonnet 5. It was about 3.1% on Claude Sonnet 5.5 and 3.1% to 3.2% on Claude Opus 5.5.